Every night a car wash chain's point-of-sale system writes a `data.csv`, and a home-made script trims it to fifty sample rows for the prompt. Managers want answers drawn from the whole file.

Claude's code execution tool can analyze the file itself inside its sandbox. Getting it there takes three steps: upload it with the Files API, point to it from the user message with a `container_upload` content block placed beside a text block holding the instruction, and include the tool in the request. In the Python SDK:

```python
from pathlib import Path
import anthropic

client = anthropic.Anthropic()

file_object = client.files.upload(file=Path("data.csv"))

response = client.messages.create(
    model="claude-opus-5-6",
    max_tokens=4096,
    messages=[{
        "role": "user",
        "content": [
            {"type": "text", "text": "Analyze sales by site and wash package"},
            {"type": "container_upload", "file_id": file_object.id},
        ],
    }],
    tools=[{"type": "code_execution_20250825", "name": "code_execution"}],
)
```

The block's `file_id` is the `id` that the upload returned.